**Decision guide: is an MCP prompt the right fit?**

A prompt in the Model Context Protocol (MCP) is a template that a server offers with named arguments. The questions below apply to protocol version 2026-07-28.

**Should the action start without the user asking for it?** Then a prompt does not fit. Prompts are user-controlled: they need explicit invocation and are never triggered automatically. When the model should decide on a call, use a tool, which is model-controlled.

**Do you want the same workflow each time?** A prompt fits well. Free-form typing is unstructured, whereas a prompt lets the user choose a template such as "Plan a vacation", enter structured input (New York to Barcelona, June 15-22, $3000, 2 travelers) and get consistent execution based on that template.

**Do the inputs need types such as numbers or dates?** Prompt arguments have none, and a budget or a traveler count is sent as a string like any other value. Put the expected format in each argument's `description`, with wording such as "First day of the trip, as YYYY-MM-DD" or "Comma-separated list of interests".

**Which inputs must the user supply?** Only those marked with `required` set to `true`. Setting it to `false` and omitting it have the same effect: the argument is optional.

**Which method should the client call?**

| Need | Method | Returns |
| - | - | - |
| See which prompts exist and which arguments each accepts | `prompts/list` | Array of prompt definitions |
| Retrieve the prompt that the user chose | `prompts/get` | Array of prompt messages |